`rollout_percentage` is an optional number or null on the `inference_hooks_config_updated` activity in the Claude Compliance API feed (`GET /v1/compliance/activities`). It gives the percentage of requests and uploads, from 0 to 100, that Inference hooks inspect after the change. A value of 0 disables inspection. Null carries a different meaning: the update did not change the percentage.